Priya leads a small mobile team and wants to know which models her developers get after updating their terminal coding assistant, and what they cost. Version 2.1.354 of Claude Code, Anthropic's agentic coding tool, added two models. Claude Opus 5.6, with the model ID `claude-opus-5-6`, has a 1M context and is priced at $4/$20 per Mtok (million tokens). Claude Sonnet 5.6, with the ID `claude-sonnet-5-6`, also has a 1M context and costs $2/$10 per Mtok. The release made them the default Opus and default Sonnet models on most plans and providers, though not on all of them. One gap affects a contractor on Priya's team who connects through Amazon Bedrock's Mantle endpoint (`bedrock-mantle`): as of 2.1.354, neither Opus 5.6 nor Sonnet 5.6 was available there yet.